**Acting on code versus advising about it**

A chat-based assistant replies with text, and applying that text is your job. Claude Code works differently: its tools let it open files, execute commands, and make the changes itself, so it acts instead of only giving advice. During that autonomous work you can follow along, steer it somewhere else, or leave. The name for this workflow is agentic coding.